**Q: `toArray()` vanished after I upgraded the Anthropic PHP SDK past 0.3.0. Bug?**

It was removed on purpose. Version 0.4.0 of the Anthropic PHP SDK (anthropic-sdk-php), released on 2025-11-24, dropped the `toArray()` alias to `__serialize()`, which was described as confusing, in favour of `toProperties()`.

That was one of three breaking changes in 0.4.0. The other two were a redesign of the client methods and the exposure of services and service contracts, so check your client calls as well. The release also added raw methods, support for raw responses and real enums to the client.